**Q: Our owner stored settings on the Slack Enterprise Grid itself. Can I fetch them with the Python SDK like any workspace's settings?**

No, look in claude.ai for them. In the Claude Tag API (beta, Claude Enterprise organizations only), a channel stored under the Grid's Slack ID inherits any settings that an owner stored on the Grid. Such a setting's source names them as a `slack_workspace`, which suggests Get Slack Workspace:

```python
client = anthropic.Anthropic()

workspace = client.beta.organization.claude_tag.slack_workspaces.retrieve(
    "slws_011CZkZnWa7xPc3uJfZe5LgT"
)
```

That call reads a workspace that's set up, but it returns `404` when you pass the ID from a Grid setting's source. The Grid, which groups several workspaces under one company, isn't a resource of the API.